**Half the pilot group isn't being checked**

*All ten testers hold the role we selected for Inference hooks, but our server only sees traffic from some. What did I miss?*

Check what each tester is set to. When **Inspect** is **Only selected roles** in Inference hooks (Claude Enterprise), a member's requests reach your AI security server only if the member is set to **Custom roles** and is assigned a selected role. Anyone set to another role, such as **User**, **Owner** or **Primary owner**, is skipped even while holding the selected role. If no member meets both conditions, nobody is inspected.

Broad roles get no automatic inclusion either: a custom role whose **Capability access** is **All capabilities** or **All generally available** counts only when you select it.